Kwame's nightly job at a construction supply company is meant to copy the organization's whole list of Claude API keys into an internal database. It sends one request, saves whatever arrives and stops, so later keys never make it in.

The job needs a loop over the List API Keys endpoint, `GET /v1/organizations/api_keys`, and each response carries the values that drive it. `last_id` is the last ID in the `data` array, and passing it as the `after_id` query parameter fetches the next page. `has_more` indicates whether more results exist in the requested page direction. Kwame saves `data`, checks `has_more`, and while it is true sends another request with `after_id` set to the latest `last_id`.

Moving backward mirrors this: `first_id`, the first ID in `data`, goes into `before_id` to fetch the previous page.